`data.type` is the field in a Claude Managed Agents webhook payload that names the kind of event, such as `session.status_idled` or `vault_credential.refresh_failed`. It is also the unit of subscription. Each endpoint is subscribed to particular `data.type` values, and Anthropic delivers to that endpoint only the events whose type is among them.